**Questions and Answers: Reporting on Claude Cowork After Launch**

**What should users hear in the first week?**
Send early usage tips and quick wins, along with success stories from pilot users or champions, the enthusiastic adopters who help their peers. A reminder about training resources and the support channel belongs in the same week.

**What makes a good success story?**
It names a specific task that someone delegated and features the deliverable that came back. "An analyst received a formatted report" supports the message better than "an analyst used Cowork."

**How often does leadership get numbers?**
Usage updates go to leadership monthly and draw on the success metrics set for the rollout: whether people use Claude Cowork, how deeply, and whether it is paying off. Quarterly reviews assess adoption progress and recalibrate targets.

**Is there a counting pitfall in those updates?**
Where members have the unified Claude experience, which brings Chat and Cowork together, the admin dashboard and the Analytics API (Enterprise plan only) report their usage under "Chat and Cowork unified." Include that category when adding up Cowork spend, tokens or messages, or the totals will seem to fall as members move over.

**Why not simply report hours saved?**
Time saved is the easiest figure to reach for, and that is why the payoff question is the hardest to answer well. The biggest source of impact is work that was not happening before, which a time-saved number misses.

**What keeps users engaged over time?**
Share regular tips and feature spotlights. New plugins, scheduled task patterns and Chrome workflows are examples of suitable topics.